**I figured a Claude Managed Agents transcript disappears when the session finishes, like a stateless request under zero data retention. Have I got that wrong?**

You have. Sessions in Claude Managed Agents (beta) are stateful resources, and their transcripts persist until you delete them, so cleanup is a step you take yourself. Managed Agents is not eligible for zero data retention (ZDR), and neither are vaults, its feature for registering per-user credentials and referencing them by ID in a session. One exception exists: self-hosted Managed Agents under Legacy ZDR. Outside that case, attaching a vault to a session, or leaving it off, makes no difference to the ZDR status.